# Working directories in Claude Code

A Claude Code session has a set of folders whose files Claude can reach, called working directories. The set begins with one member: by default, Claude has access to files in the directory where you started Claude Code. That folder is the primary working directory, and it keeps that role until the session moves to a new one, for example when you run `/cd` or work in a worktree.

Any further folder is an additional directory. Claude Code accepts one at three different moments:

| When | Mechanism |
| :- | :- |
| At startup | The `--add-dir <path>` CLI argument |
| During a session | The `/add-dir` command |
| As persistent configuration | The `additionalDirectories` key in settings files |

An added folder gets no special permission treatment. Its files follow the same rules as those in the original working directory. Claude can read them without prompting, apart from the check that Claude Code applies to network paths, and editing them follows whichever permission mode the session is currently in. A mode that asks before editing a file in the starting folder therefore also asks before editing one in an added folder.

Adding a folder can involve a trust step. Workspace trust is your acceptance of a folder as one that Claude Code may work in. On Claude Code v2.1.326 or later, if you use `claude --add-dir` or `/add-dir` in an interactive terminal session and your workspace trust doesn't cover the folder, Claude Code asks you to trust it first.

For example, this command starts a session in the current directory with a sibling folder available as well:

```bash
claude --add-dir ../shared-lib
```